Joaquín sells a chess-coaching app for iPhone and Mac that reaches Claude through App Attest. He wants a newer model to write the post-game commentary and needs to know whether his apps can call one, and what else to review before submitting the update.

On January 5, 2027, iOS and macOS apps that use App Attest became able to call Claude Opus 5.6 and Claude Fable models, so both of his apps qualify. The models come with a condition: they require 30-day data retention. A developer whose app uses one of them should check the app's App Store privacy details.

His release checklist therefore has two items. One is pointing the commentary feature at Claude Opus 5.6 (`claude-opus-5-6`) or a Claude Fable model. The other is reviewing the App Store privacy details with the 30-day retention in mind.